**What does a minimal contextual retrieval function look like in Python?**

*Can you show me the function that gets context from Claude, and does the context go before or after the chunk?*

It goes before. This version comes from Claude Academy's "Claude with Amazon Bedrock" course, where `add_user_message` and `chat` are the example's helper functions:

```python
def add_context(text_chunk, source_text):
    prompt = f"""
    Write a short and succinct snippet of text to situate this chunk within the 
    overall source document for the purposes of improving search retrieval of the chunk.
    
    Here is the original source document:
    <document>
    {source_text}
    </document>
    
    Here is the chunk we want to situate within the whole document:
    <chunk>
    {text_chunk}
    </chunk>
    
    Answer only with the succinct context and nothing else.
    """
    
    messages = []
    add_user_message(messages, prompt)
    result = chat(messages)
    
    return result["text"] + "\n" + text_chunk
```

The function fills the prompt with the source text and the chunk, sends it to Claude, and returns Claude's text, a newline, then the original chunk.